A developer at a municipal transit agency has thousands of pages of maintenance manuals. He wants an app that finds the relevant passages and hands them to Claude along with a mechanic's question, but he does not know how to split the manuals up or search them.

That pattern is Retrieval Augmented Generation (RAG), taught in the "RAG and Agentic Search" module of the Claude Academy course "Building with the Claude API". The module has seven lessons:

- Introducing Retrieval Augmented Generation
- Text chunking strategies
- Text embeddings
- The full RAG flow
- Implementing the RAG flow
- BM25 lexical search
- A Multi-Index RAG pipeline

"Text chunking strategies" addresses his splitting question, while the embeddings, BM25 and multi-index lessons bear on search. The module comes directly after the quiz on tool use with Claude and lists no quiz of its own.